Direct sessions with a wind farm's parts-ordering agent now pause for an engineer's approval. Sessions started through the maintenance planner, which delegates to that agent, still order parts without pausing.

The planner is a coordinator in Claude Managed Agents on Amazon Bedrock (beta): an agent with a list of other agents. Setting the permission policy `{"type": "always_ask"}` on the parts agent doesn't reach the coordinator's new sessions until the coordinator itself is updated to name the parts agent's new version.

Two rules govern that update. It must include the coordinator's whole list of agents, because the update replaces the list. It must also keep the `version` (C#, Go: `Version`) of every other entry, since an entry without one moves to that agent's latest version. Planner sessions that already exist stay unchanged, so the developer archives each of them and starts a new one.